**The MCP charter pull request**

The pull request that submits a charter for a Model Context Protocol (MCP) working group or interest group goes to the `modelcontextprotocol/modelcontextprotocol` repository and adds three things:

1. The charter file, at `docs/community/working-groups/<name>.mdx` or `docs/community/interest-groups/<name>.mdx`.
2. A navigation entry under Working Groups or Interest Groups in `docs/docs.json`.
3. A line under "Current groups".

An MCP Core Maintainer reviews the pull request after it is opened.